**The connection test request in Inference hooks, field by field**

A connection test checks that an Inference hooks endpoint, the AI security server of a Claude Enterprise organization, returns a verdict. Its request has these traits:

- `source.application` is `config-test`.
- `actor.id` is null, so `actor.groups` is null or absent.
- `source.client` can be `null` or absent.

The `config-test` value isn't exclusive to connection tests, because automatic circuit-breaker recovery checks use it as well.